**One shared budget for a whole team on a Claude apps gateway**

*I'm new to this. Can a whole group on our Claude apps gateway share $5,000 a month, rather than only having per-person caps?*

That is a pooled budget: a single monthly limit that the entire group spends against. You create it by adding `pooled_budget` to the request that sets the group's monthly cap. For $5,000, the field is:

```json
"pooled_budget": {"amount": "500000"}
```

The same request also takes the group's `scope`, `"period": "monthly"`, and its own `amount`. Keep the two amounts apart. The one inside `pooled_budget` is the shared limit, while the `amount` outside it remains each member's individual cap. Spend limits are enabled by the `admin` section of `gateway.yaml`.